**Q: I've rewritten my Claude Cowork prompt five times and the PRD drafts are still so-so. Surely it's a matter of finding the right phrasing?**

Phrasing is probably the wrong place to spend your effort. What Claude Cowork gives back is mostly determined by what you put in. For a PRD (product requirements document), three inputs move the draft further than any rewording of the prompt: a real template, one PRD you like, and honest interview answers. Put your organization's template and a PRD whose depth you like in the working folder, name both files in the prompt, and ask Cowork to interview you before it drafts. Invest in those three inputs first.